**127.0.0.1 counts as private, doesn't it? Then why would the MCP tunnel proxy on Claude Platform refuse it?**

The proxy's default covers exactly three ranges, the RFC1918 blocks `10.0.0.0/8`, `172.16.0.0/12` and `192.168.0.0/16`. Loopback, `127.0.0.0/8`, is not one of them, so a proxy with default settings won't dial it. You can allow it by adding `127.0.0.0/8` to `upstream.allowed_ips` in `config/mcp-proxy.yaml`, but do that for local testing only. Since setting `allowed_ips` replaces the default list, add back any private ranges that your other upstream MCP servers live in. This restriction is the SSRF protection in MCP tunnels on Claude Platform, a feature currently in research preview.